# Contract to Ledger Extraction in Claude Cowork

Contract to ledger extraction is a Claude Academy use case for finance teams working in Claude Cowork. Claude reads executed (signed) contracts, pulls the fields needed under ASC 606, the revenue recognition standard, into a revenue recognition ("rev-rec") intake sheet, and flags exceptions before they reach the general ledger (GL).

## Inputs and outputs

The work happens in one working folder. The accountant puts three kinds of files there: the executed contract PDFs, the rev-rec intake template, and the accounting policy memo. Once Claude is pointed at the folder, it reads each contract and writes two things back to the same place, the populated intake sheet and the exception list.

## The prompt

```
Extract the ASC 606 fields (performance obligations, standalone selling price, contract term, billing schedule, variable consideration) from every executed contract into the rev-rec intake sheet, and flag any that don't match a standard pattern for my review before booking.
```

Five fields are named in the parentheses, and naming them matters. With the exact ASC 606 inputs spelled out, the sheet returns with the columns the company's policy uses. Generic contract metadata is what the explicit list avoids.

## Where judgment stays

The second half of the prompt asks for exceptions, which leaves accounting judgment with the accountant. Standard deals flow through, while unusual ones stop for a person to review before booking.

The phrase "standard pattern" has no fixed meaning in the prompt. It means whatever the ASC 606 policy memo in the working folder says it means, which is why the memo belongs in the folder next to the contracts and the template.